Claude's file creation feature can consolidate scattered inputs of different file types into a native Excel workbook with live formulas and formatting. For instance, meeting notes in a text file and an existing tracker in a CSV can be merged in the Claude app into one multi-sheet file. Opened in Excel, the output is fully editable: changing a value updates the dependent calculations, newly added data inherits the formatting rules automatically, and the user can expand the analysis with their own additions.